The portfolio skill in the ip-legal plugin of Anthropic's claude-for-legal repository handles US copyright by the date of the work. It says works created in 1978 or later need no maintenance, while pre-1978 works may have had renewal obligations. If an asset pre-dates 1964, the skill flags it for attorney review, noting that such works are rarely in scope for modern portfolios.